The QuickDesign skill's Gate 1, the plan summary shown before paid generation, normally includes an explicit wait: Claude emits the plan, waits for "go", then proceeds. The skill, published in anthropics/claude-plugins-community, allows that wait to be skipped in only two situations. One is that the user's original request contained `--yes`, `proceed`, `auto`, `--no-confirm` or something similar. The other is that Claude Code is running in auto mode.